An IT services consultant prospects in bursts. He finds names one evening, writes emails another, and rarely records any of it, so his CRM shows almost nothing about who has been contacted.

The `/grow-pipeline` command in the Claude Small Business plugin turns the whole routine into one request. It finds new prospects, writes outreach in his voice, and logs every touch in the CRM. It does this by running three skills, which are instruction sets for single tasks: lead-finder, outreach-composer and crm-autopilot. Skills that run others in sequence ask for his decision between steps, and Claude shows the result before anything sends.

He needs a Pro, Max, Ultra, Team or Enterprise plan. After adding the plugin in Claude on the web or the desktop app and connecting tools such as Apollo, Clay, Gmail and HubSpot, he types `/` and selects `/grow-pipeline`.